The nf-core/atacseq test command runs version 2.1.2 of the pipeline through Nextflow with the `test` and `docker` profiles and writes its results to a folder named `test_atacseq`:

```bash
nextflow run nf-core/atacseq -r 2.1.2 -profile test,docker --outdir test_atacseq
```

According to the nf-core/atacseq reference in the bio-research plugin (repository anthropics/knowledge-work-plugins), the run is expected to last about 15 minutes and to create peaks and BigWig tracks, which are coverage files for genome browsers.